**Does every request from a linked billing app need a beta header?**

No. An app that uses Claude Platform OAuth linked billing on the Claude API may make many kinds of calls, and the deciding question for each is whether it carries `billing_policy`. Calls without `billing_policy` need no linked billing beta header. Calls that do carry it need one, because the feature is still in beta, and the value to send is `user-profiles-billing-2026-10-01`.